An app that needs to delete a Zoom IQ conversation by conversation ID, or move one to a new host ID by conversation ID, will find both APIs under the same classic OAuth scopes. So will an app that adds conversations, whether from a file ID or download URL or from a meeting record URL or meeting UUID. The Zoom plugin's scope reference, `classic-scopes.md` in anthropics/knowledge-work-plugins, associates all four write APIs with `iq_conversation:write` and its admin form, `iq_conversation:write:admin`.